**When did `execution_identity` show up for Managed Agents in the Google Cloud package?**

A teammate mentioned `execution_identity` on agents, and I'm trying to work out which release of the TypeScript google-cloud-sdk package brought it in.

Version 0.1.0, dated 2026-10-14. In that release, the google-cloud-sdk package in Anthropic's TypeScript SDK (anthropics/anthropic-sdk-typescript) added `execution_identity` to agents in Managed Agents as an API feature. That version also added native OpenTelemetry tracing to the client, so if your app registers a global tracer provider, expect SDK spans in your traces after moving to it, unless you pass `openTelemetry: false` or set `ANTHROPIC_OPEN_TELEMETRY=false`.